**Get Bundle Repositories (Claude Tag)**

Get Bundle Repositories is a read endpoint in the Claude Tag beta organization API. It returns the GitHub repositories to which a Bundle grants Claude write access or read-only access, and it gives them by their current names.

```
GET /v1/organizations/claude_tag/bundles/{bundle_id}/repositories
```

Two kinds of access are excluded from the response: access to a personal account's repositories, and access that Claude's GitHub App cannot use now.